**The `self-hosted-2026-12-01` beta and `wag` credentials**

`self-hosted-2026-12-01` is a beta name used when setting up workload authorization grants (beta) in self-hosted Claude Managed Agents. Among the steps that give an agent access to an MCP server, only the request that creates the `wag` vault credential needs it. On that request it appears beside the Managed Agents beta:

```
anthropic-beta: managed-agents-2026-04-01,self-hosted-2026-12-01
```